Clinical Trial Forecast, the skill with plugin ID `clinical-trial-forecast@life-sciences` in the anthropics/life-sciences GitHub repository, is licensed under Apache 2.0. Its README refers readers to the `LICENSE.txt` file for the terms. The skill runs in Claude Science and returns a probability of success for a registered clinical trial, a cited report and the simulation model behind the number.